**Thought experiment: why a passing smoke test says little about rule scope**

Suppose a pod in a self-managed OpenShift cluster authenticates to the Claude API with Workload Identity Federation (WIF), meaning its projected service account token is exchanged for an Anthropic access token. The pod's environment holds the WIF variables, including `ANTHROPIC_IDENTITY_TOKEN_FILE` and `ANTHROPIC_FEDERATION_RULE_ID`, so the Anthropic Python SDK client is built with no arguments:

```python
import anthropic

client = anthropic.Anthropic()

message = client.messages.create(
    model="claude-opus-5-6",
    max_tokens=1024,
    messages=[{"role": "user", "content": "Hello, Claude"}],
)
print(next(block.text for block in message.content if block.type == "text"))
```

A printed reply shows that this pod satisfied its federation rule, the object whose `match` block decides which tokens are accepted. It does not show which other pods would satisfy the rule.

Imagine that the rule's `subject_prefix` is `system:serviceaccount:*`. The test passes, yet that value covers all service accounts in the cluster, and any pod could get a federated Anthropic token. Imagine further that the rule has no `audience` matcher. It then also matches default-audience tokens, which all pods already have projected.

Now picture the narrow version. The subject is the complete `system:serviceaccount:<namespace>:<name>` string, such as `system:serviceaccount:inference:inference-worker`, with no `*` at the end, so namespace and service account name are both fixed. The rule also requires `audience`. The Python code is unchanged and prints its reply just as before, provided the pod runs under that service account and projects the matching audience. Telling the two setups apart requires reading the `match` block.